A bioinformatician on a Windows PC dismissed a prompt in the Claude Science desktop app with **No**. His Python analyses ran fine, but cells couldn't use git to fetch his pipeline code.

He had declined the app's one-time Windows permission. That permission lets cells run git and Command Prompt scripts and lets PowerShell change folders. **Yes** has Windows ask for approval, which means an administrator's password for someone who isn't an administrator. **No** leaves those features off. Python and R cells work either way, which explains why only git failed.

To grant the permission later, he opens **Settings** > **Permissions**, clicks **Ask Windows now**, and approves the Windows request.

These steps apply to the standalone desktop app, which has closed: access ended on December 16, 2026 (January 8, 2027 for Enterprise), and Claude Science is now in Claude.